For close-ups in a weather station's charting program, a developer has been cropping the already shrunken picture of the desktop. The axis numbers stay blurry.

The computer use toolset (`computer_toolset_20260801`, used here with Claude Opus 5.5 on the Claude API) defines two separate capture members that the application implements. `screenshot` takes empty input (`{}`) and returns the full display as an image. `zoom` takes `region: [x0, y0, x1, y1]`, the top-left and bottom-right corners of an area:

```json
{
  "type": "tool_use",
  "id": "toolu_...",
  "name": "zoom",
  "toolset_name": "computer",
  "input": { "region": [100, 200, 400, 350] }
}
```

The correct response captures only that region from the display at full resolution. It then scales the image to fit within the usual screenshot dimensions, keeping the region's aspect ratio unchanged.